Helen coordinates volunteers for an animal shelter. She has two ideas for persuading visitors to join the shelter's mailing list, no wording for either, and nothing written to greet those who join. She also wants a count of the people who really completed the process.

The Claude marketplace listing for the Email List Growth - Automations.app plugin addresses each of these needs. According to the listing, the plugin drafts signup copy and welcome emails, A/B tests offers, and measures confirmed subscribers. An A/B test compares two versions against each other, which suits Helen's two ideas.

Signup copy covers the wording of her invitation, the welcome email covers the greeting, and the confirmed-subscriber measure covers her count. The plugin's skill for measurement and testing is `email-signup-testing-and-attribution`. Helen installs the plugin through "Add to Claude" on its listing.